To show a remote user's newly started screen share in a Windows app, the canvas has to come from the share action delivered in the Zoom Video SDK callback, through `action->getShareCanvas()`. The Zoom plugin's example then calls `subscribeWithView(mainShareWindow_, aspect)` on that canvas. A failed call leaves nothing tracked, since the subscription is stored only under this condition:

```cpp
if (ret == ZoomVideoSDKErrors_Success) {
    ShareSubscription sub = {action, user, type, true};
    activeSubscriptions_.push_back(sub);
}
```

These steps run on `ZoomVideoSDKShareStatus_Start`, in the `HandleShareStart` method of `ScreenShareManager`.